After moving his company's data-analysis agent from laptops into a container on a remote server, Kenji found that it no longer saw any of the instruction folders that analysts kept in their home directories. He feared a full rewrite.

The agent uses Agent Skills, folders that each hold a `SKILL.md` file. An agent in a container or on a remote server has no access to the user's local filesystem, so discovery must work differently depending on the skill's scope. Project-level skills can be scanned from a cloned repository. User-level and organization-level skills must be provisioned from an external source. Built-in skills can be packaged in the deployment artifact.

Only discovery changes. Once skills are available to the agent, parsing, disclosure (telling the model which skills exist) and activation (loading a skill's full instructions) work the same as for a local agent, so Kenji keeps that code.